After cutting off internet access for the code Claude runs, an administrator named Sanjay is surprised to learn that a colleague still moved a file from Claude to a connected app. He suspects the setting failed.

It worked as designed. In Claude's code execution and file creation, the **Allow network egress** toggle controls whether code in the sandbox, the isolated container where Claude runs code, can reach the network. It doesn't cover MCP (Model Context Protocol) integrations. If those are enabled, network communication remains possible through their connections regardless of the network egress setting, and that includes file transfers with connectors.

Sanjay's next step is to evaluate his organization's MCP configurations separately from the egress setting.